**`safeguards_storage` and the value `none`**

`safeguards_storage` is a field on a Workspace in the Anthropic API, as exposed by the Anthropic Python SDK. Version 2.23.0 of the SDK, released on 2026-12-18, added `none` to the values that this field can take. The `none` value is the one for zero data retention, so Python code that handles a Workspace's `safeguards_storage` should recognize it from that version on.